**Q: Can I kick off Step 4 of the clinical-trial-protocol skill and walk away? And how does it avoid running out of room on such a long document?**

Plan to stay for part of it. In Step 4 (Clinical Protocol Operations and Statistics) of this skill from Anthropic's healthcare plugin, the sample size calculation is interactive and requires user input: Claude is told to ask the user for statistical parameters and then run `scripts/sample_size_calculator.py`. As for length, the step stays within output token limits by focusing on Sections 8-11 only. The earlier sections come from Steps 2 and 3, and joining everything into one protocol is left to Step 5.